**A tool connection that works without an Owner but lacks BAA coverage**

Some features in a Claude Enterprise organization with the HIPAA configuration need no action from an Owner and still fall outside Anthropic's Business Associate Agreement (BAA). The configuration covers local Claude Code and Cowork sessions, yet a tool connection that a member sets up on their own computer is one such uncovered feature: a local MCP server. Owners should tell members not to put protected health information (PHI) into it. Managed settings or the Claude Desktop policy can disable local MCP servers.